The README of Anthropic Sandbox Runtime (srt) gives two pieces of advice to an embedder, meaning an application that embeds the library, that offers the Windows (alpha) loopback setting `network.allowLocalBinding`. Where it offers the setting, it should say that applications needing different values cannot share a machine. It should also treat the `wfp_loopback_mismatch` error as "the machine is installed the other way", not as a broken install.